An internal script at a furniture retailer looks up a Claude Managed Agents agent by an ID that a colleague types in. When the ID is wrong, the colleague sees a whole response body, and the developer wants a short readable reason.

The `ant` CLI can cut an error down to its message. `--transform-error error.message` selects that field from the error response, and `--raw-output` prints it without quotes:

```bash
ant beta:agents retrieve --agent-id agent_011CZZVDfwpymJkThABEftc3 \
  --transform-error error.message --raw-output
```

No agent has this ID, so the output is:

```text
GET "https://api.anthropic.com/v1/agents/agent_011CZZVDfwpymJkThABEftc3": 404 Not Found
Agent not found.
```

The line with the method, URL, and status still comes first, because the flag reduces only the body. The script should expect two lines, both on stderr, and an exit code of 1.